**Skills go in `container`, not in my prompt, so surely they have nothing to do with prompt caching on the Claude API?**

They do affect it. Agent Skills are rendered into the system prompt in a fixed order, which makes them part of the cacheable prefix. An identical list yields the same prefix and a cache hit; a changed list breaks the cache. Sending these two Python `container` values in succession causes a miss:

```python
first = {"skills": [{"type": "anthropic", "skill_id": "xlsx", "version": "latest"}]}
second = {
    "skills": [
        {"type": "anthropic", "skill_id": "xlsx", "version": "latest"},
        {"type": "anthropic", "skill_id": "pptx", "version": "latest"},
    ]
}
```

Adding `pptx` to `xlsx` alters the prefix. For the best caching performance, send the same Skills in the same order on every request.